**Q: I always run `/reload-plugins` after installing a plugin from a second terminal. Is that still necessary?**

That habit predates Claude Code 2.1.337 (December 4, 2026). The release improved plugin loading so that an open session could load plugins installed from outside it without `/reload-plugins`. The improvement covered two cases: plugins installed by `claude plugin install` in another terminal, and plugins installed by a SessionStart hook.

For example, you can leave a session open in one terminal, run `claude plugin install` in a second one, and the open session can load the new plugin with no reload command. If you aren't sure that your installation includes the improvement, run `claude --version`.